# A pairing session: preparing Rust code for a new Claude API capability

Mara and Devin had a ticket to adopt a new capability in a service built on the Anthropic Rust SDK, which is itself in beta.

"Is it a named beta?" Devin asked. If so, he explained, they would call `client.beta()`, use the types in `anthropic::types::beta`, and name the beta with `add_beta()` on the params builder. He showed the pattern with context management:

```rust
let question = BetaMessageParam::user("Hello, Claude");
let params = MessageCreateParams::builder()
    .model(Model::ClaudeOpus5_6)
    .max_tokens(1024)
    .messages([question])
    .add_beta(AnthropicBeta::ContextManagement2025_06_27)
    .build();
let message = client.beta().messages().create(params).await?;
```

Mara said their case was a request parameter and a response field for which the SDK had no types. `extra_field()` would send the parameter. For the field, they would run `cargo add serde_json` and convert the response to JSON, remembering that a field missing from the response reads as null.

Devin wanted a test first, so they enabled the `test-util` Cargo feature. It allows testing against `anthropic::transport::mock::MockHttpClient`, which returns queued responses and records requests. The names `new_parameter` and `new_field` are placeholders:

```rust
let api = MockHttpClient::new();
api.push_message(Message::mock("Hi!"));

let params = MessageCreateParams::builder()
    .model(Model::ClaudeOpus5_6)
    .max_tokens(1024)
    .messages([MessageParam::user("Hello, Claude")])
    .build();
let params = params.extra_field("new_parameter", true);
let message = api.client().messages().create(params).await?;

assert_eq!(message.text(), "Hi!");
assert_eq!(api.last_request().json()["max_tokens"], 1024);

let fields = serde_json::to_value(&message)?;
println!("{}", fields["new_field"]);
```

Mara pointed at `api.client()`, which supplies the client that the test calls through.